**Q: Slightly alarmed here. Our Claude usage report shows a service account with an ID starting `svac_`, and nobody on my team created it. It's not in our list of service accounts either. What could it be?**

If your organization runs Claude Managed Agents, that is a known explanation. Usage from some Managed Agents sessions is reported under a service account that Anthropic manages, with an ID of the form `svac_...`.

The account isn't listed alongside the service accounts that you create, which is why your search came up empty. This applies to the usage report of the legacy Usage and Cost API for Claude Console organizations. Only some sessions are reported this way, so don't assume that all of your Managed Agents usage sits under that account.